Projects in Claude Cowork, the workspaces that hold their own files, links, instructions, and memory, are available wherever members of a Team or Enterprise organization use Cowork. One kind of project is more limited. When a project is tied to a local folder, it supports Cowork sessions on desktop only.